**Which `MessageCreateParams` do I import for Claude's tool runner in Java, and what does the call around it look like?**

Import the beta class, `com.anthropic.models.beta.messages.MessageCreateParams`. The tool runner, which executes the tools Claude requests and sends back the results, is a beta feature reached through `client.beta().messages().toolRunner(...)`. Build the params with a model, a token limit and a user message, then call `.addTool(...)` once per `BetaRunnableTool`. Below, `getWeather` and `calculateSum` are runnable tools defined earlier:

```java
AnthropicClient client = AnthropicOkHttpClient.fromEnv();

BetaToolRunner runner = client.beta()
    .messages()
    .toolRunner(MessageCreateParams.builder()
        .model(Model.CLAUDE_OPUS_5_6)
        .maxTokens(1024)
        .addUserMessage("Is it sunny in Lisbon? And what's 8 + 34?")
        .addTool(getWeather)
        .addTool(calculateSum)
        .build());

for (BetaMessage message : runner) {
    IO.println(message);
}
```

The returned `BetaToolRunner` is iterable, so an enhanced `for` loop gives you each `BetaMessage` from Claude in turn.